**Scheduled deployments: two areas of extra limits**

Scheduled deployments are among the agent features that behave differently on a self-hosted Claude Managed Agents server than on the hosted service. The extra limits fall into two areas. One concerns what a scheduled deployment can use. The other concerns timing, since there are cases in which runs are late or skipped. Check both before you move an application that relies on them.